**Gating gateway access by domain or by group with Google Workspace**

With `oidc.issuer` at `https://accounts.google.com`, a Claude apps gateway signs Claude Code developers in through Google Workspace, but the id_token arrives without groups. One option is to work by email domain: `oidc.allowed_email_domains` gates membership, and `managed.policies.match.email_domain` assigns policies. The other option keeps group-based rules in `allowed_groups` or `managed.policies`, and it requires configuring `oidc.google_groups`.